When Claude creates a scheduled task from a chat or session in Claude Desktop on 3P, the task inherits the cost labels of that chat or session. Users enter a scheduled task's labels in its form, and each run carries whatever labels the task holds. These labels are usage tags, a beta feature that administrators define, and they work on scheduled tasks in Claude Desktop 19.28495.1 or later.